A vineyard's harvest-log app feeds each line of its agent's live output straight into a JSON parser, which throws an error on the very first line.

The live output of a Claude Managed Agents session (beta header `managed-agents-2026-04-01`), read from `/v1/sessions/$SESSION_ID/events/stream`, is in server-sent events (SSE) format. Each message pairs an `event:` line naming the event with a `data:` line holding the JSON:

```
event: agent.message
data: {"type":"agent.message","id":"sevt_...","content":[{"type":"text","text":"I'll review..."}],"processed_at":"..."}
```

The `event:` line is not JSON, and the `data:` prefix is not part of the object. The fix is to read lines, take what follows `data:` and parse only that. The parsed object repeats the event name in `type`, has an `id` and a `processed_at` value, and for `agent.message` holds the reply in `content`. Session event IDs start with `sevt_`, which separates them in the app's logs from a session ID such as `sesn_abc123`.